A quality tester at a small webinar company files a bug report: during a call in the Windows app, a caption appeared quickly and then its wording changed. The lead engineer has to decide whether anything is broken.

The Zoom plugin's guide to live transcription with the Zoom Video SDK for Windows, kept in the anthropics/knowledge-work-plugins repository, describes this behavior. It notes that "Interim results allow real-time display but may be revised." An interim result is a provisional caption, with the message type `ZoomVideoSDKLiveTranscriptionOperationType_N`. It lets text appear in real time, and its wording can change later.

The guide's example prints every message as it arrives and appends ` (final)` when the type is `ZoomVideoSDKLiveTranscriptionOperationType_Complete`. It saves a message to the transcript only when that message is final.